**Fixing a repository that is too big for a Claude Tag marketplace**

Moving plugins into a smaller repository dedicated to them is one remedy when a GitHub repository is too big to serve as a Claude Tag plugin marketplace. Uploading the plugin as a zip file is the other. The symptom shows up during registration through **Sync from GitHub**: if the repository's archive exceeds 512 MiB, the dialog reports that it can't be used as a plugin marketplace, and the line beneath starts with `Download too large`.